Five agents and two minutes are two limits that shape a cobrowse session. Five is the largest number of agents who can join one customer's session. Two minutes is the window in which an automatic reconnection is attempted after the customer refreshes the page. The get-started guide in the Zoom plugin gives these numbers for the Zoom Cobrowse SDK.